# Three correlation rows compared: scheduler, dashboard and cron

Triage references in Anthropic's anthropics/oncall-kit repository have five parts: Symptoms, First checks, Correlation table, Known causes and Escalation. The correlation table pairs an observation with a second condition, states what the pair usually means, and names a next step. Every row records its provenance. Three rows from the kit's fictional example for CI runner infrastructure each link a symptom to something that happens at a particular time, yet they blame different components.

| | Scheduler row | Chart row | Cron row |
|---|---|---|---|
| Observation | Queue age climbs, available count is normal | A capacity chart flatlines after every deploy | Jobs die at a consistent wall-clock time |
| Second condition | A scheduler deploy in the window | The metric emits one series per pod, and a consumer reads the first series | A cron (cleanup, image GC) fires at that time |
| Usual meaning | Scheduler regression: capacity exists but is not assigned | The consumer sees a dead pod's last minutes, not the live fleet | The cron kills or starves live jobs |
| Next step | Propose rolling back the deploy | Aggregate across series (max/sum) at the query, and never index into the series list | Correlate the cron schedule, then propose rescheduling |
| Provenance | seen 1×: INC-113 | seen 1×: INC-149 | seen 1×, unverified: INC-125 |

In the first and third rows, jobs are actually harmed. In the second, the fault lies in how a metric is read. All three patterns were each seen once according to their invented incident IDs, and only the cron row is marked unverified.